# Worked example: from an OAuth test token to a first chart

A developer wants `claude-opus-5-6` to use a charting tool on a remote Model Context Protocol (MCP) server that requires OAuth. She uses the MCP connector (beta) in the Claude Messages API through the Python SDK.

The connector takes an access token in the server definition's `authorization_token` parameter, and the OAuth flow has to be complete before the API call. For a test token she starts the MCP inspector, which needs Node.js:

```bash
npx @modelcontextprotocol/inspector
```

In the left sidebar she sets **Transport type** to **SSE** (the other choice is **Streamable HTTP**) and enters the server's URL. On the right she clicks **Open Auth Settings**, then **Quick OAuth Flow**, and authorizes on the OAuth screen. She follows **OAuth Flow Progress**, clicking **Continue** until **Authentication complete** appears, and copies the `access_token` value.

That value replaces `YOUR_TOKEN`, and her server's address replaces the sample URL:

```python
import anthropic

client = anthropic.Anthropic()

response = client.beta.messages.create(
    model="claude-opus-5-6",
    max_tokens=4096,
    betas=["mcp-client-2026-11-21"],
    mcp_servers=[
        {
            "type": "url",
            "url": "https://example-server.modelcontextprotocol.io/sse",
            "name": "example-mcp",
            "authorization_token": "YOUR_TOKEN",
        }
    ],
    tools=[{"type": "mcp_toolset", "mcp_server_name": "example-mcp"}],
    messages=[{"role": "user", "content": "Chart our revenue by quarter."}],
)

print(response)
```

Because she wants the picture itself, `mcp-client-2026-11-21` is her single MCP beta header. The chart then goes to the model and appears in the response, unless the API leaves it out. Adding a second `mcp-client` header alongside it would return a 400 error. Refreshing the token as needed remains her job.